**Q: Token's configured for the Claude Code Discord plugin. How do I get my DMs through to Claude?**

You pair your Discord account with the session. Claude Code has to be running with the channel flag first:

```sh
claude --channels plugin:discord@claude-plugins-official
```

While it runs, send your bot a DM on Discord, and the bot answers with a pairing code. Enter that code in your Claude Code session:

```
/discord:access pair <code>
```

Your next DM then reaches the assistant. Should the bot stay silent when you message it, check that your session was started with `--channels`.